An audit committee member wonders why a modest related-party account appears on the list for testing when its balance is small. Size is only part of the picture in the audit-support skill of Anthropic's finance plugin, which lists qualitative factors for deciding that an account is significant in SOX 404 scoping. An account may involve complex accounting, such as revenue recognition, derivatives or pensions. It may be susceptible to fraud, as with cash, revenue and related-party transactions. It may have had prior misstatements or audit adjustments. It may involve significant management judgment or estimates. It may also be a new account or come from a significantly changed process. The related-party account falls under susceptibility to fraud, which explains its place on the list. The skill treats significance as context-specific and ultimately assessed by auditors.